On-call engineers at an online chess academy get paged for databases and queues, but nothing tells them about the bucket that the company supplies to Claude Platform from its own cloud account. They want an incident to open when that bucket has a problem and to close when it is healthy.

Organization webhooks, which are in beta, carry both signals. Anthropic runs a daily check on buckets used as customer-owned storage, and two event types added on November 23, 2026 report the outcome:

- `external_storage.failed` is sent when the bucket fails the daily check.
- `external_storage.recovered` is sent when it passes again.

The webhook handler opens an incident on the first event and resolves it on the second. Since the check is daily, these events reflect a daily result, and the team sets its alert expectations to match.